Standards grounding for math in Anthropic's `k12-lesson-differentiation` skill follows Step 2, "Ground in standards", in the skill's SKILL.md, and it has two branches. With the Learning Commons Knowledge Graph connected, Claude is to use the Math section of `references/learning-commons-kg.md`. Without that connection, Claude proceeds from its best knowledge and adds the disclaimer footer to the teacher plan. The Knowledge Graph connector gives Claude access to academic standards across all 50 states and the progressions beneath them.